**What does "bound to a different conversation" mean?**

*My app rewrites the system prompt partway through a chat. That worked on Claude Sonnet 5.5, so I assumed earlier turns were mine to edit. On 5.6 I get a 400.*

When you send a thinking block back, the Claude API verifies that everything before it is unchanged: the system prompt, the tools, and the earlier messages. Rewriting the system prompt mid-conversation fails that check. On Claude Sonnet 5.6, a Messages API request that fails it returns the "bound to a different conversation" 400 error by default. An identical request might succeed on Claude Sonnet 5.5, so past success there proves nothing about the newer model. Before switching, look through your code for anything that edits earlier turns.